**Finding session files on disk**

The Claude Agent SDK writes each session, the conversation history of an agent run, to disk automatically. To locate those files, first check whether the `CLAUDE_CONFIG_DIR` environment variable is set. If it is, look in `$CLAUDE_CONFIG_DIR/projects/`. Otherwise Claude Code keeps them as `.jsonl` files in a folder named after the encoded working directory, following the pattern `~/.claude/projects/<encoded-cwd>/*.jsonl`.